**I set `CLAUDE_CODE_DISABLE_NONESSENTIAL_TRAFFIC` in my shell profile ages ago. I figured it had nothing to do with code review, but could it be why ultrareview isn't working for me?**

Yes, it could. Ultrareview, the research-preview cloud review that Claude Code starts with `/code-review ultra`, needs feature-flag fetching. Claude Code skips that fetch when an environment variable such as `CLAUDE_CODE_DISABLE_NONESSENTIAL_TRAFFIC` is set, so with the variable in place you're missing one of ultrareview's requirements.

That variable is one example of a setting that turns the fetch off, so look for others of the same kind too. If you want to keep it set, use `/code-review` to review your changes locally. The other requirements, such as signing in with a claude.ai account, apply either way.